Content moderation, as Anthropic's cookbook "Content policy enforcement with Claude" defines it, is the process of checking content against a written policy before it goes out and then deciding what happens to it: publish it, reject it, or send it to a human reviewer. The policy is a plain-English document written by a policy, legal or brand team. The content can come from anywhere, including user comments, seller listings, advertiser creatives and marketing campaigns, and it arrives continuously, often at volumes no human team can keep up with.